A few minutes after saving changes to an onboarding helper in claude.ai, Kwame from the HR systems team hears that new hires still see the old behavior. He wonders whether his save was lost.

Two fields of the Plugin object in the Plugins API, which is limited to Claude Enterprise organizations, help answer that. `latest_version_id` is the newest version, and `served_version_id` is the version claude.ai serves to members. They differ while the newest version is not the served one, for example when a version saved in claude.ai is waiting for its content scan:

```json
"latest_version_id": "pluginver_01KaZmQpRsTuVwXyZ2b4c6d8",
"served_version_id": "pluginver_01K9wPcHd4Rm2Tx8Vq6Ln3Sb"
```

A mismatch like this shows that a newer version exists but members are not receiving it. Kwame also looks at `served_version_pinned`, since new versions normally take over on storage only while that flag is false.